`client.on()` registers event listeners on a Zoom Meeting SDK client. Apart from connection status, the Zoom plugin's Embed Meetings guide uses it for four events: 'user-added' when a user joins, 'user-removed' when a user leaves, 'active-speaker', whose payload includes `userId`, and 'error' for SDK errors.

```javascript
client.on('user-added', (payload) => {
  console.log('User joined:', payload);
});

client.on('user-removed', (payload) => {
  console.log('User left:', payload);
});

client.on('active-speaker', (payload) => {
  console.log('Active speaker:', payload.userId);
});

client.on('error', (payload) => {
  console.error('SDK Error:', payload);
});
```